**Q: We have two workloads: millions of short outputs that a validator checks, and an agent that works through long multi-step tasks. Where does the smallest Claude model belong?**

Consider it for the first workload and keep it off the second. The smallest Claude model fits high-volume work with checkable outputs, and it does not fit long agentic loops.

Anthropic's measurement on knowledge questions shows the trade. The smallest model answered at a fraction of the cost per question of the model one tier below Claude Fable 5.1, with markedly lower accuracy. A validator lets you catch the wrong answers. Remember that a failed attempt still bills its tokens and then the retry, so price the model in cost per completed task on your own traffic.